**Four kinds of tools in one request**

*My Messages API request for `claude-sonnet-5-6` mixes a server tool, tools from the MCP connector, the `wait_20261101` tool and my custom `export_report` tool. Which of them can deliver a result later?*

Only `export_report`. An async call is one whose first `tool_result` has `status: "running"`, with the final result sent afterwards, and that is open only to custom tools that the request defines. A call to a server tool can't be async, and neither can a call to a tool of the MCP connector. The wait tool is excluded as well: your application leaves the `wait` call unanswered while it waits and then answers it with an ordinary result. Server tools and the MCP connector also have limits when they're combined with async tools.